A principal investigator has a participant in hospital with a complication that the consent form already warns about. He asks whether it must also be filed as a new, unforeseen risk. According to Anthropic's clinical-trial-protocol skill, an individual serious adverse event (SAE) that is expected and consistent with known risks is just an SAE. It does not count as an unanticipated problem (UP), because a UP must be unexpected, related or possibly related to the research, and suggest greater risk than previously recognized.

Protocol Section 8.4 names a second exclusion. Protocol deviations that neither increase risk nor affect participant rights are not unanticipated problems either. A deviation that does increase risk to participants is listed among the skill's examples of a UP.